**Calculation: a 50-pixel Claude button on the web and in an app**

A layout calls for a "Link your Claude account" button 50 pixels tall, both on a website and in a mobile app. The button is part of Claude Platform OAuth, a prerelease Beta Service that can change and might not be suitable for production use.

**Starting point.** With 14-pixel text on a page whose root font size is 16 pixels, the button is 40 pixels tall. The relevant CSS is:

```css
gap: calc(10em / 14);
min-height: calc(40em / 14);
padding: calc(8em / 14) calc(12em / 14);
border-radius: calc(8em / 14);
font-size: 0.875rem;
```

In each `calc(Nem / 14)`, N is the size in pixels when the text is 14 pixels.

**Scale factor.** 50 / 40 is 1.25, so the text becomes 17.5 pixels, or 1.09375rem. The only edit is `font-size: 1.09375rem;`. The size inside the line `font: 500 0.875rem/1.4286 ...` isn't changed.

| Part | Default | At 1.25 times |
| --- | --- | --- |
| Height | 40 | 50 |
| Padding above and below | 8 | 10 |
| Padding at the sides | 12 | 15 |
| Corner radius | 8 | 10 |
| Logo width and height | 20 | 25 |
| Gap | 10 | 12.5 |
| Border | 1 | 1 |

The border and the focus outline don't scale.

**The app.** A button built without HTML follows the same colors, sizes and scaling rule, so the right column applies to it. Its logo is `claude-logo.svg`, a single path filled with `#D97757` in a `viewBox="0 0 24 24"` file that is 24 wide and 24 high. The app draws it at 25 by 25.